# Risk review: who can get an administrator's token from the mock sign-in provider

**Subject:** the mock sign-in provider included in the self-hosted Claude Managed Agents release, used with the Docker Compose development stack.

**Why it exists.** The console on a self-hosted server needs single sign-on (SSO). The mock provider supplies that sign-in for a trial. Trying the console is optional, and the provider needs port 8080 to be free on the machine.

**Intended use.** A developer opens `http://127.0.0.1:8400/` in a browser on the machine that runs the stack, clicks **Continue with SSO**, and picks **alice**, the demo administrator.

**The exposure.** The provider gives an administrator's token to anyone who reaches it. Two groups beyond the developer can reach it under specific conditions:

| Party | Condition |
|---|---|
| Sandbox containers | Docker Desktop |
| Machines on your network | Some Docker Engine releases before 28.3.3 |

**What the sandbox row means.** Sandbox containers are where the agent's tool calls run. You can identify one by sending a session this message:

```text
Run `hostname` with the bash tool and tell me the output.
```

The reply begins with `cma-sandbox-`, which is the container's name and evidence that the command ran in a sandbox and not on your machine. This command lists the same container:

```bash
docker ps --filter label=cma-server.sandbox
```

On Docker Desktop, these containers are among the parties that can reach the provider and receive a token.

**Control.** Use the mock provider with throwaway data only. The Compose stack itself is not for production. It serves plain HTTP, and because agent tools run in containers on the host, the machine should hold nothing you need to protect.